# Worked example: steering a Claude Code cloud session from the browser

Priya opens claude.ai/code and starts a cloud session, a Claude Code session that runs on cloud infrastructure, to refactor a date-parsing module.

**Choosing a model.** In her terminal, `/model` opens a picker. A cloud session takes the value as an argument, so she types:

```
/model sonnet
```

The same pattern applies to `/effort`, `/color`, and `/rename`: the value follows the command and no picker or slider opens. Each argument form follows the availability notes for its command.

**Turning on fast mode.** Fast mode is available on Priya's account, and the session's environment runs a Claude Code version at or above v2.1.271. Both are required, so `/fast` toggles fast mode for this session.

**Correcting a message.** While Claude is working, she sends "also update the parser tests" and notices she meant the formatter tests. Because Claude is busy, the message is waiting in the queue. She clicks the ✕ on it, the text comes back to the message box, and she edits and resends it. Had Claude already read the message, it would have stayed in the conversation.

**Finding a missing file.** Claude pushes its work to a branch, then makes one more edit at her request. She opens the diff view, which compares against the base branch, and the newly edited file isn't listed. After a push, the list can omit changes made since that push. Before any push, it can omit changes from commands Claude ran, such as a formatter. She asks Claude to commit and push, which adds the change to the list.